On a Friday afternoon, Kwame's inventory assistant cannot reach the warehouse's Model Context Protocol (MCP) server. He has restarted things at random twice and wants an orderly approach.

When an MCP server fails to connect, there are five steps. First, check the client logs. Second, verify that the server process is running. Third, test the server standalone with the MCP Inspector, the interactive testing UI. Fourth, verify protocol compatibility by calling `server/discover`, which shows the protocol versions the server supports. Fifth, check the `_meta` fields that accompany each request; in protocol version `2026-07-28` these must carry `io.modelcontextprotocol/protocolVersion` and `io.modelcontextprotocol/clientCapabilities`. Kwame then inspects the request's `_meta` next to the `server/discover` response to confirm that both sides declared what he expected.